**Avoiding missed audio callbacks when joining a Zoom Video SDK session**

Audio callbacks can be missed if audio connects as part of joining a session, possibly before the session is fully established. To avoid this, the Zoom plugin's "UI Integration Guide for Zoom Video SDK Windows" (in Anthropic's knowledge-work-plugins repository) advises leaving audio disconnected at join time and starting it afterwards with `startAudio()` inside `onSessionJoin`. Its production quality review found the problem, at medium severity, in both the Win32 sample and the C++/CLI wrapper. The setting responsible is `sessionContext.audioOption.connect = true`, and the recommended replacement is:

```cpp
sessionContext.audioOption.connect = false;
// Then call startAudio() in onSessionJoin callback
```